PowerPoint closed unexpectedly on a consultant's laptop in the middle of a Claude action, and his administrator asks what trace remains. Claude for M365 keeps crash-detection records in the IndexedDB database `claude-office-inflight`, one for each add-in pane that is running a tool call. They are scoped to the device profile, not the individual user.

A record holds a random pane ID, the conversation's ID, the Office app and version, the start time, the tool's name, the identifier of the add-in build that started the call, and whether extra protection for Claude's scripts was on. In Excel, Word, and PowerPoint it adds the document's file path or URL, if it had one when the add-in opened. For a connector's tool, or a tool the add-in does not have, a fixed label replaces the name.